Oluwaseun has just inherited administration of a Claude API organization from a departing colleague. Among the notes is an ID starting with `fdis_` and the comment "trusted, do not lose." He wants to understand what exactly is being trusted, and for what purpose.

The ID points to a `FederationIssuer` object. In the Claude API, this object records an external identity provider (IdP) that the organization trusts for the RFC 7523 jwt-bearer grant. It is a registered OIDC provider, and its `issuer_url` must match the `iss` claim of the JWT exactly.

To see which provider the note refers to, Oluwaseun calls the Get Federation Issuer endpoint, `GET /v1/organizations/federation_issuers/{federation_issuer_id}`, with that ID. He first runs `ant auth login --scope org:admin`, because the endpoint needs an `org:admin` OAuth access token and does not accept Admin API keys.